Claude for Outlook, Anthropic's add-in for the Outlook inbox and calendar, shares context with Claude for Excel, Claude for PowerPoint, and Claude for Word. Because of that shared context, Claude can work across the Office apps a person has open within one conversation, and nothing has to be copied from one app to another. An attached letter of intent can be opened in Word with its email thread already loaded as context. Numbers from an email can be pulled into an Excel model that is open. The add-in is generally available on Pro, Max, Team, and Enterprise plans, and not on the Free plan.